A product analyst wants numbers on whether a conversational setup helper keeps new users around, especially those whose first attempt fails. The Claude customer case study on Vapi, a voice agent platform, reported such figures for Composer, its Claude-powered setup agent. Vapi counts usage in call minutes. Reaching 10 call minutes is initial activation, and 100 call minutes is deep activation, Vapi's milestone for sustained platform usage. Compared with users who didn't engage Composer, Composer users were 2x more likely to reach 10 call minutes and nearly 3x more likely to reach 100. For failed starts, the case study reported that users who engaged Composer after a failed first call were 3x more likely to reach deep activation rather than churning.